Whenever a new ticket arrives in her company's help desk system, Aisha wants her agent to hear about it. Today someone has to ask the agent "anything new?" several times an hour so that it queries the Model Context Protocol (MCP) server again.

The MCP Events extension, identifier `io.modelcontextprotocol/events`, lets a client subscribe to upstream events and receive them by one of three delivery modes: poll, push or webhook. It is opt-in, so both her client and the server must declare it in the `extensions` field of their capabilities. Modes vary by client. In the community-maintained MCP Extension Support Matrix, an Events entry that names modes means the client supports only those, while a check means all three. Most of these implementations predate SEP-3415 reaching Final and track the draft specification.